**One reusable Python function for adding context**

Sofia, a Python developer following Claude Academy's course on Claude with Google Cloud's Vertex AI, wants a single call that takes a passage and its parent document and returns text ready to index. The course's contextual retrieval example, `add_context`, does this. It relies on the course's own helper functions `add_user_message`, `chat` and `text_from_message`.

```python
def add_context(text_chunk, source_text):
    prompt = f"""
Write a short and succinct snippet of text to situate this chunk within the
overall source document for the purposes of improving search retrieval of the chunk.

Here is the original source document:
<document>
{source_text}
</document>

Here is the chunk we want to situate within the whole document:
<chunk>
{text_chunk}
</chunk>

Answer only with the succinct context and nothing else.
"""

    messages = []
    add_user_message(messages, prompt)
    result = chat(messages)

    return text_from_message(result) + "\n" + text_chunk
```

The prompt reaches Claude as a single user message. The return value puts Claude's context first, then a newline, then Sofia's original chunk.